A construction firm is closing a finished project and removing two departing engineers in the same week. The developer of its site-report summarizer wants to know which Claude credentials will die as a result.

Each type of Developer API key on Claude Platform has its own end condition:

* A **personal key** stops when its owner leaves the organization or is removed from it.
* A **service account key** stops when the service account is archived.
* A **legacy workspace key** stops when its workspace is archived.

Scope adds two more conditions. A personal or service account key scoped to one workspace also stops when its owner loses access to that workspace or when the workspace is archived. Removing the engineers ends their personal keys. Archiving the project's workspace ends its workspace keys and every personal or service account key scoped to it.